"Claude in Microsoft Foundry: Tool Integrations in Practice" is an on-demand webinar listed on Anthropic's claude.com site. It starts from the premise that "a single well-crafted prompt only gets an agent so far," and it shows how to take agents further with the tool integrations available for Claude in Microsoft Foundry hosted on Azure. The session builds workflows from scratch, covering the setup choices that matter most and how to get them right from the start. Its featured speakers are Amanda Wong of Applied AI at Anthropic and Haoran Cheng, a Product Manager at Microsoft.